**Admin sessions reach beyond IAM**

An Admin session in the Claude Console for Claude Platform on AWS carries abilities that sit outside IAM. It can view request metadata on the **Logs** page. It can also modify settings that IAM does not govern, for example the organization's spend limit and the spend limits of individual workspaces. These abilities are part of why the IAM action `AssumeConsole`, which opens the Console, belongs only with principals who may see and act on the whole organization.